# Worked example: predicting `manifest_version` for a Plugin version

An administrator at a Claude Enterprise organization is building a table of Plugin versions from the Claude Plugins API and wants to know what the `manifest_version` field of each version will hold. The field is the `version` from the Plugin's manifest (`.claude-plugin/plugin.json`), normalized for display in two steps.

First, a single leading `v` or `V` is removed. Second, the result is tested: it must have 1 to 64 characters, begin with a digit, and use only ASCII letters, digits, `.`, `+` and `-`. A value that fails the test yields `null`.

| Manifest `version` | After step one | Returned |
|---|---|---|
| `"v1.4.0"` | `1.4.0` | `"1.4.0"` |
| `"V2.0.0-rc1"` | `2.0.0-rc1` | `"2.0.0-rc1"` |
| `"latest"` | `latest` | `null` (starts with a letter) |
| `"vv3"` | `v3` | `null` (only one `v` is dropped) |
| `"1.0_beta"` | `1.0_beta` | `null` (`_` is not allowed) |

The administrator then considers two cases that the manifest alone does not explain.

One Plugin is synchronized from a repository. Such a Plugin gets its versions from the repository and takes no uploads, since only a Plugin in a `manual` marketplace accepts them. For a synchronized plugin, the `version` of its `marketplace.json` entry can take the place of the manifest's `version`, so the returned value may differ from what the manifest says.

Another Plugin has an old version with a well-formed manifest `version`, yet the field is `null`. That version was stored before claude.ai began recording the field in August 2026, and such versions return `null`.